**Q: When an API key is created or revoked in Claude for Government, can the Compliance API tell me which key it was, what it could read, and whether Anthropic did the revoking?**

Yes, through fields that Claude for Government release 2026.11.10.2 added to Compliance API activities. On `api_key.created`, the `scopes` field says what the key can read. On `api_key.revoked`, three fields say which key it was: `api_key_id`, `name`, and `partial_key_hint`. When Anthropic revokes a key, `reason` is `anthropic_revoke` and `detail` says why. To find revocations by Anthropic, look for `api_key.revoked` activities whose `reason` is `anthropic_revoke`, then read `detail` for the explanation.